Mechanics at a motorcycle workshop chain query a tablet app that attaches the same 200K-token service manual to each question. The developer wants to stop paying the full input price for that manual and needs real numbers for Claude Sonnet 5.6.

Prompt caching fits: the repeated content is written to a cache and later read from it. On Claude Sonnet 5.6, the write costs more than ordinary input, and the read costs much less.

| Operation | Price / MTok (million tokens) | 200K-token manual |
| :-- | :-- | :-- |
| Base input | $2 | $0.40 |
| 5-minute cache write | $2.50 | $0.50 |
| 1-hour cache write | $4 | $0.80 |
| Cache read | $0.10 | $0.02 |

A write that is never read is more expensive than sending the manual uncached. The $0.10 read price is specific to Claude Sonnet 5.6, since cache read rates differ by model.